**Reusing one procedure across many calls**

An application often needs Claude to follow the same procedure on call after call. The Claude Platform offers a way to package that procedure a single time and then use it again in later API calls. The feature is called Skills. It fits when the thing being reused is a procedure, whereas MCP servers are the choice for connecting Claude to third-party tools.